How long Claude deliberates on a task in Claude Code is governed mainly by one control, called effort. For ordinary feature work with a well-defined scope, the starting value is already enough: the default Opus model runs at `medium` on most plans and providers, though not on every one. When a task calls for more or less thinking than that, the command to type in the session is `/effort`.